**Q: What does ultrareview do with a branch that has no commits in common with its base?**

With no merge base (no shared history), or no base branch in the repository at all, Claude Code's ultrareview falls back to reviewing every tracked file. Ultrareview is the research preview cloud code review behind `/code-review ultra`. The fallback requires a full clone and applies the same size limits as a branch review, by default 500 changed files and 8,000 changed lines, which can change.

It launches in only two situations: you confirm in the launch dialog, or you run the `claude ultrareview` subcommand yourself. In `claude -p`, and anywhere else neither happens, ultrareview refuses, says the review would cover every file, and directs you to an interactive session.